`_template/PREFLIGHT.md` in anthropics/claude-code-playground governs how an entry may use third-party material. Third-party names, logos, assets, datasets and trademarks are allowed only with permission or in a clearly nominative way, meaning simply to refer to the thing by name. Every third-party product that the entry names needs its own line in the README's Third-party notices section, described in `_template/README.md`. Assets must be the repository owners' own or openly licensed, with attribution where required.